An IT contractor maintains a list of the outside services that his client's tools talk to. The client, a chain of car washes, wants to add a plugin to Claude for answering sales leads, and the contractor needs a name and an address for his list.

The plugin is Lead Follow-Up for GoHighLevel from MakeBox, which shows the GoHighLevel leads that are waiting for an answer, drafts an SMS or email for each, and sends only approved messages. It includes a connector, the part that links Claude to an outside service. The connector is named Makebox Ghl, and it connects to this address:

```
mcp.makebox.ai
```

Both details appear under "What's included" on the plugin's Claude marketplace listing, above its six skills. The contractor enters Makebox Ghl as the name and `mcp.makebox.ai` as the address.